**Q: Set network access to None on my Claude Code cloud environment. Startup hook's `npm install` now fails. Related?**

Yes. A SessionStart hook is a command Claude Code runs when a session starts or resumes, and install commands inside it, such as `npm install` or `pip install -r requirements.txt`, need to reach package registries over the network. With the environment's network access level set to **None**, these hooks fail. To let the installs work, use a level that can reach the registries. **Limited** access with the **Allow package managers** checkbox checked, the configuration of a new environment, allows hosts such as registry.npmjs.org and pypi.org. An organization with the unified HIPAA configuration applied has separate rules for which domains sessions can reach.